Claude Opus 4.7 introduced the tokenizer that is now current for Claude, and it marks the dividing line for converting tokens to words. With the current tokenizer, 1M tokens corresponds to roughly 555k words, or about 2.5M Unicode characters. For models that came before Claude Opus 4.7, such as Claude Opus 4.5, the same 1M tokens fits about 750k words.